# Calling `bedrock-mantle` from a terminal without the `ant` CLI

Someone who wants a quick prompt from the shell may reach for `ant`. For Claude in Amazon Bedrock on the `bedrock-mantle` endpoint, that tool is the wrong choice, because it does not sign requests for this endpoint. It can call `bedrock-runtime`, the endpoint of the `InvokeModel` and `Converse` APIs. For `bedrock-mantle`, two routes remain: cURL and the SDK.

**Route one: cURL.** With AWS credentials exported, this command signs a request for `us-east-1`:

```bash
curl https://bedrock-mantle.us-east-1.api.aws/anthropic/v1/messages \
  --aws-sigv4 "aws:amz:us-east-1:bedrock-mantle" \
  -u "$AWS_ACCESS_KEY_ID:$AWS_SECRET_ACCESS_KEY" \
  -H "x-amz-security-token: $AWS_SESSION_TOKEN" \
  -H "content-type: application/json" \
  -H "anthropic-version: 2026-10-21" \
  -d '{"model": "anthropic.claude-opus-5-5", "max_tokens": 1024,
       "messages": [{"role": "user", "content": "Name three sorting algorithms."}]}'
```

The `--aws-sigv4` option, the `-u` key pair and the `x-amz-security-token` header make up the signing. The remaining headers declare JSON content and `anthropic-version: 2026-10-21`.

**Route two: a short Python script.** Install Bedrock support with `pip install -U "anthropic[bedrock]"`, then save this file:

```python
from anthropic import AnthropicBedrockMantle

client = AnthropicBedrockMantle(aws_region="us-east-1")

message = client.messages.create(
    model="anthropic.claude-opus-5-5",
    max_tokens=1024,
    messages=[{"role": "user", "content": "Name three sorting algorithms."}],
)

print(next(block.text for block in message.content if block.type == "text"))
```

The last line goes through `message.content` and prints the text of the first block whose `type` is `"text"`.

The cURL route needs no SDK and keeps every header in view, which suits a one-time check. The Python route suits repeated use, since the client locates credentials and the script prints only the reply text.